**Get Workspace as a test for the default workspace**

Get Workspace returns details for a single workspace ID, which makes it the way to identify an unknown `workspace_id` seen in Usage and Cost Analytics API (beta) rows. For a Claude Console organization's default workspace, the response contains `"name": "Default"`. The check is useful because List Workspaces omits the default workspace unless the request passes `include_default=true`.